Smarter Drafter's listing in the Claude marketplace makes a claim about where the text of its documents originates: "Every word in the output comes from your firm's approved precedents." The listing also states, "No hallucinated clauses, no fabricated citations." Both statements concern the Smarter Drafter MCP, which connects Claude to a firm's document automation engine, and both are the listing's own claims.